`orElse(false)`, chained onto `entry.downloadable()`, supplies the answer when an entry in a Managed Agents session's file list has no downloadable value. The Anthropic Java SDK returns that value as an optional, and this pattern counts a missing one as not downloadable. Loops over the beta, session-scoped list need the check because the list contains the files you mounted as well as the session's output files.

```java
var page = client.beta().files().list(FileListParams.builder()
    .scopeId(session.id())
    .addBeta("managed-agents-2026-04-01")
    .build());
for (var entry : page.autoPager()) {
    if (!entry.downloadable().orElse(false)) continue;
    System.out.println(entry.id() + " " + entry.filename());
}
```